During code review for a veterinary appointment assistant on Azure, one comment reads: "Our tenant ID is already in the issuer address. Why repeat it in the access rule?" The reviewer wants the duplicate removed.

The observation is correct, but the line is worth keeping. In Workload Identity Federation with Microsoft Entra ID, the federation issuer's URL is tenant-specific, so it already pins the tenant whose tokens can be exchanged for Anthropic access tokens. Matching `claims.tid` in the federation rule is defense in depth: it guards against configuration drift if somebody edits the issuer record later.

```json
"claims": {
  "oid": "9f8e7d6c-1a2b-3c4d-5e6f-...",
  "tid": "<TENANT_ID>"
}
```

The `tid` claim has the same value in v1.0 and v2.0 tokens. It does not identify a workload, because every identity in the tenant can request a token for the audience, so the `oid` match remains in the rule.